**Four mistaken beliefs about headers in the `anthropic` Python SDK 1.x**

*"The new header rules mean rewriting our header code."* Most projects that upgrade from 0.x change nothing here. Only two patterns need an edit: one header name written in two casings where the code counted on both lines being sent, and header values of type `bytes`, which now raise and must be converted with `.decode()`.

*"Case-insensitive matching applies only to the headers on a single request."* It covers every route by which custom headers reach the SDK: `default_headers`, `extra_headers`, `with_options(default_headers=...)` and the `ANTHROPIC_CUSTOM_HEADERS` setting. When these are merged, a later entry replaces an earlier one with the same name, however either is capitalised. Removal follows the same rule, so `omit` drops a header even when its casing differs from the spelling that added it.

*"Headers that the SDK adds on its own are unaffected by mine if I capitalise the name differently."* The SDK's own headers take part in the same merge. A custom header that shares a name with one of them replaces it, and a difference in casing does not keep the two apart.

*"Two spellings of a name are a way to send two values."* On 1.x the second spelling overwrites the first, and one value is lost. Join the values with a comma and send them under one name:

```python
# 1.x keeps only "billing"
scoped = client.with_options(
    default_headers={"X-Scope": "search", "x-scope": "billing"}
)

# Both values are sent
scoped = client.with_options(
    default_headers={"X-Scope": "search,billing"}
)
```

Whether the application truly depended on both lines is a question for its owner, since the duplicate may have been accidental.